**Q: My understanding is that the Avanquest PDF API Extension can also create PDFs from other file types, such as images or HTML. Is that correct?**

Yes. The Avanquest PDF API Extension, a Claude marketplace plugin that connects Claude Desktop to the Avanquest PDF API as an MCP (Model Context Protocol) server, lists three tools that convert into PDF. `html_to_pdf` starts from HTML, `img_to_pdf` starts from images, and `txt_to_pdf` starts from text. Each name puts the input format first and ends in `_to_pdf`. These three are the "and back" direction in the marketplace listing's phrase "converting PDFs to multiple formats and back"; tools such as `pdf_to_text` and `pdf_convert_to_word` work in the other direction.